**Q: I keep hearing about Figma Make. Do I have to describe my app from nothing in a prompt, or can I start from screens I already drew?**

Either starting point works. Figma Make is a Claude-powered Figma product that creates interactive prototypes or apps from descriptions or from existing Figma designs. You can type a prompt describing what you want, or copy your mockups from Figma Design. Claude then turns that input into a fully functional prototype with complex logic, animations and responsive behaviors. Holly Li, product manager for Figma Make, put it this way in Anthropic's case study: "You can either start from scratch or start with an existing design that you've created in Figma."